`diagnostics.previous_message_id` expects the `id` of the response you received on the preceding turn. Cache diagnostics, the Claude API feature that explains prompt cache misses, stores a lightweight fingerprint for each opted-in request and keys it by the response `id`, so that `id` identifies which fingerprint the new request is compared against. In the Anthropic Python SDK, where `r1` is the previous response, the argument looks like this:

```python
diagnostics={"previous_message_id": r1.id}
```

The earlier request must itself have included the `diagnostics` object, or no fingerprint was stored for it.